A reviewer who wants to list members and invites, look at installed plugins and connectors, check the IP allowlist, and pull Compliance API records doesn't have to pick a separate read scope for each. Claude Enterprise groups all user management reads, all Compliance API reads, all Plugins API `GET` calls, all Connectors API `GET` calls (beta), and the IP allowlist read (beta) under one Enterprise Admin API key scope, which is `read:org_audit`.